Five complaints pile up about the Claude-based workbench at a market research firm, and the developer wants to label them before fixing anything. The workbench runs on Agent Skills, directories of instructions and bundled files, and each complaint is a typical failure of one evaluation dimension.

- An analyst mentioned a spreadsheet while only wanting to discuss the data, and a Skill fired anyway: **triggering accuracy**.
- A Skill referenced files that do not exist in its directory: **isolation behavior**.
- A new Skill's description was too broad and stole triggers from existing Skills: **coexistence**.
- Claude skipped validation steps or used the wrong libraries: **instruction following**.
- A generated report had formatting errors or missing data: **output quality**.

These five dimensions are also the approval gates to establish before any Skill is deployed.